**The limit warning is still on screen. Am I locked out of Claude?**

*I bought usage credits for my Max plan precisely so I wouldn't get stopped, but I hit my limit and the "approaching your limit" notice is still there. Did the credits not work?*

They probably did. On Claude's paid plans (Pro, Max, and Ultra), the approaching-limit notification can linger right at the point where your usage moves over to usage credits, which makes it look like a cutoff when it isn't one. Two conditions have to hold: usage credits must be enabled in Settings > Usage, and you must have funds available. When both are true, send your next request. It goes through on usage credits, billed at standard API rates, and you can keep working.